**Do I need to fill in `tools` and `model` for every Claude Code subagent, or is there a bare minimum?**

You can leave both out. In the YAML frontmatter at the top of a subagent file, only `name` and `description` are required:

```markdown
---
name: code-reviewer
description: Reviews code for quality and best practices
---

You are a code reviewer.
```

The `name` is the subagent's unique identifier, and the `description` says when Claude should delegate to it. All other fields are optional. A subagent without `tools` inherits every tool available to subagents, and one without `model` runs on a model that Claude Code picks. The Markdown after the closing `---` is the system prompt.